A game studio's dialogue-writing tool lost its ability to charge customers when its billing account was archived. The admin has agreed on a time with customers and unlinked each one in the Claude Console, and needs the remaining steps.

For Linked billing, the Claude API beta where customers pay for Claude usage through their own Claude organization, the OAuth app needs a new operator service account:

1. Create another service account and its federation rule, which lets the back end call the Claude API as that account. The account must be a member of the app's default workspace.
2. On the **Client authentication** tab, click **Change** under **Operator service account**, select the account, and click **Change service account**.
3. Make the back end authenticate as it, and wait a few minutes.
4. Have each customer link again with their existing user profile, and store the new connection ID and OAuth tokens over the earlier ones.